Follow-up work after a graded deliverable does not require a fresh session in Claude Managed Agents (beta). Once an outcome, the goal that a grader scores against a rubric, has ended with a terminal result, the same session remains usable for ordinary conversation or for a further goal. Earlier history stays in the session when further goals follow. Running goals in sequence this way, each through its own `user.define_outcome` event, is called chaining outcomes.